Some Zoom apps on Windows need only a meeting window arranged their own way, perhaps with a custom toolbar and controls placed around the video. If the team also cares about building quickly and never has to touch the video pixels, the Zoom plugin's Meeting SDK (Windows) skill, part of Anthropic's knowledge-work-plugins repository, points to letting the SDK do the drawing. That option is named SDK-Rendered and is built on `ICustomizedVideoContainer`, where the app positions video elements with `SetPos(RECT)` while the SDK handles decoding and rendering.